**Does Pydantic throw away response fields it doesn't recognize?**

*I sent an extra parameter and expect an undocumented property back from the Claude API. I assumed the Python SDK's typed models would drop it and I'd have to parse raw JSON.*

They are still reachable on the parsed object. Responses in the Anthropic Python SDK are Pydantic models, and undocumented properties are available as extra fields in two ways. Read a single one as an attribute when you know its name, or use `model_extra` for a dict of all of them:

```python
from anthropic import Anthropic

client = Anthropic()

response = client.messages.create(
    model="claude-opus-5-6",
    max_tokens=1024,
    messages=[{"role": "user", "content": "Hello"}],
)

print(response.model_extra)   # dict of all extra fields
print(response.unknown_prop)  # one extra field
```

`unknown_prop` is a stand-in, so replace it with the actual property name.